**Q: I already added a connector to my own claude.ai account. Is the Datadog connector in Claude Tag the same thing, basically an MCP server?**

No on both counts. The Datadog connector that an admin adds for Claude Tag talks to Datadog's HTTP API. It isn't an MCP server, and it is separate from the personal claude.ai connectors that individual members set up for themselves. An admin adds it under Organization settings > Claude Tag > Claude's connectors, and Claude uses its own Datadog credential there. Because it works through the HTTP API, pair it with the Datadog plugin from Anthropic's plugin marketplace so Claude knows how to call that API.